When was a Claude Tag Bundle (a named set of access for Claude in Slack) created and updated, and what does it tell Claude? Each listed Bundle answers with `created_at`, `updated_at` and `instructions`, next to `id`, `display_name`, `description` and a `type` of `"bundle"`:

```json
{
  "type": "bundle",
  "id": "capp_011CZkZjLP1cWxj5EtMmdgbq",
  "display_name": "Support tools",
  "description": "Issue tracker and the support runbooks repository.",
  "instructions": "Check the support runbooks before you answer a customer question.",
  "created_at": "2026-09-12T08:15:30Z",
  "updated_at": "2026-09-30T13:02:47Z"
}
```

In the Python SDK, such entries come from `client.beta.organization.claude_tag.bundles.list()`. For a single Bundle, pass its `capp_` ID to `client.beta.organization.claude_tag.bundles.retrieve()`. The Claude Tag API is in beta and restricted to Claude Enterprise organizations.